A DevOps engineer is asked to get the agents and keys for the road trip planner quickstart (anthropics/claude-quickstarts) in place before a team demo. One script does it, and it needs ant 2.0 or later and `jq`:

```sh
./agents/setup.sh
```

The script runs this command:

```sh
ant apply --yes agents environments vaults
```

That creates the environment, the vault, the reviewer and the planner from the files in those three directories, and records their IDs in `claude-lock.json`. The app finds the resources through `src/lib/resources.ts`, which reads that lock file. After the apply, the script adds the two vendor keys, for the National Park Service and Windy, to the vault as credentials. It skips any credential the vault already holds.